# How to trade capability for cost on the Claude API, one notch at a time

Use this procedure after the free wins, such as prompt caching and batching, are in place. It applies when thinking and tool calls dominate spend and your eval has headroom, meaning that scores sit above your quality bar.

1. **Lower `effort` first.** Move down a single setting and re-run the eval.
2. **Look for a newer model in the same tier** before you consider leaving the tier.
3. **Drop one model tier, then sweep `effort` again** on the new model.

Lowering effort or tier is always a direct trade of capability for money. Step down one notch, measure against the eval, and only then take the next step.

Two multi-model designs suit particular workload shapes:

- **Advisor tool on a cheaper driver.** The driver is the model that runs the task, and it consults an advisor on hard cases. This fits traffic that is mostly routine with a few difficult cases. It is risky when no cheap signal exists to gate the consult, because the driver must then recognize the hard cases unaided.
- **Subagent for one step.** A self-contained step that generates bulky intermediate output can be delegated to a subagent, on a cheaper model if you choose. Keep the step in the main context when the deciding model relies on that intermediate material to judge well.

Finish by plotting every configuration you tested as eval score against cost per task. Take the Pareto frontier, the configurations that no other one beats on both measures, and make the cutover decision from it. The published bar for a production cutover is around fifty cases and at least five trials per configuration.